Warm-up calls, meaning `max_tokens: 0` requests that write the Claude prompt cache ahead of use, add nothing when traffic is continuous. Continuous here means that requests come no further apart than the TTL, the cache entry's lifetime. The first real request writes the entry and each later one hits it, so a separate warm call is purely an extra write. The same goes for re-warming on an interval: real requests arriving more often than every 5 minutes keep the cache warm by themselves.